The scheduled deployment, a resource type in Claude Managed Agents, has three properties to know. First, its deployment fields define it. Second, it keeps a run history, which is a record of its runs. Third, it can be paused. Deployments sit alongside agents, environments, skills, memory stores and vaults in the set of Claude API resources that the `ant apply` command of the `ant` CLI can create and update from files, starting with CLI version 1.30.0.